**I assumed `--load-workers` works everywhere in the MCP Inspector, including mcpdo and stdio servers. What are the real limits?**

It's narrower than that. `--load-workers <n>` is a CLI flag. mcpdo doesn't offer it, because an mcpdo load run executes inside the daemon on the connection the daemon already holds. Stdio is out as well: every worker opens a session of its own, so the server must use HTTP or SSE.

The worker count `n` may not be larger than `--load-concurrency` or `--load-requests`. You also can't pair it with any of these:

* stepped load
* `--load-interval`
* `--load-connections`
* `--load-churn`
* `--load-subscribe`
* `--output`